**Undoing Claude's resize is the last step before moving the mouse, right?**

*My automation converts Claude's point back to full screenshot pixels and clicks there.*

On a HiDPI display there is one more step. HiDPI screenshots have pixels that differ from the screen's logical coordinates, so a position in screenshot pixels must also be divided by the display scale factor before you act on the screen.

This Python example assumes a 2880x1800 screenshot and a scale factor of 2. The relative values are Claude's pixel coordinates divided by the dimensions of the image it processed.

```python
rel_x, rel_y = 0.5, 0.5
scale_factor = 2
click = (rel_x * 2880 / scale_factor, rel_y * 1800 / scale_factor)
print(click)  # (720.0, 450.0)
```

Skipping the division would send the pointer to (1440, 900) instead.